A museum's communications officer has three pairs of traits describing what the institution sounds like and what it doesn't. She asks whether three is enough for the guidelines.

By the standard of the guideline template in Tribe AI's Brand Voice plugin for Claude Cowork, it is one short. The pairs go in the "We Are / We Are Not" table, which the template calls "The foundational brand identity anchor." Each row sets a voice attribute beside its counter:

```markdown
| We Are | We Are Not |
|---|---|
| **[Attribute 1]** — [brief description] | **[Counter 1]** — [what to avoid] |
```

The usage notes say this table should have a minimum of 4 rows, and ideally 5 to 7. She needs one more pair to reach the minimum and two more to enter the ideal range.